On Claude Platform, a search result content block is identified by `"type": "search_result"`. It wraps text that the developer supplies, labeled with a source and a title of the developer's choosing. With citations enabled, supported models such as claude-opus-5-6 cite this text in the same way that they cite web search results, and every citation repeats the supplied source and title. The feature is designed for RAG (Retrieval-Augmented Generation), where an answer is built from retrieved documents and has to be attributed to them. One exception applies to Managed Agents, whose `agent.message` events contain no citations.